**`oidc-discovery-provider.conf`, annotated**

`oidc-discovery-provider.conf` sets up the SPIRE OIDC Discovery Provider, which serves a discovery document and JWKS (signing keys) over HTTPS for Claude API federation.

```text
domains = ["oidc-discovery.prod.example.com"]

server_api {
    address = "unix:///run/spire/sockets/private/api.sock"
}

acme {
    email        = "platform@example.com"
    tos_accepted = true
}
```

The first line names the serving host. `server_api` points at SPIRE Server's API socket, which the provider must be able to reach. `acme` uses the provider's built-in ACME support to terminate TLS. Placing the provider behind a load balancer that terminates TLS is the alternative.